A beekeeper who writes software has a hive-inspection assistant in mind and one spare desktop. Before designing anything, he wants proof that an agent's commands run in a container and that he can talk to the agent himself.

Self-hosted Claude Managed Agents can be started on that one machine with Docker Compose. The Compose stack has three parts: the server, its PostgreSQL database, and a set of workers that run each session in a sandbox container of its own. With the stack up, he chats with an agent from the terminal using the `ant` CLI, confirms that its tool calls ran in a sandbox container, and can open the same session in the console on his server.

Access is requested from the Anthropic account team. The stack is for development, not production, and the desktop should hold nothing he needs to protect.